On Monday an agent built with Claude Managed Agents works out how a team likes its reports formatted. On Tuesday a new session begins, and that knowledge is out of reach, because sessions by default have no access to what earlier ones learned. Carrying it forward takes a place where small text documents persist from one session to the next. The public beta object for this is the memory store, and its scope is the workspace.